**Q: I assumed the 5.6 models were only on Anthropic's own API for now. We're split across AWS, Google Cloud and Microsoft, so do we have to wait?**

No waiting is needed. Claude Opus 5.6 (`claude-opus-5-6`) and Claude Sonnet 5.6 (`claude-sonnet-5-6`) are both available on the same set of platforms:

- The Claude API
- Amazon Bedrock (`bedrock-runtime`)
- Claude Platform on AWS
- Claude Models on Google Cloud (Anthropic managed)
- Claude Models on Google Cloud (Google managed)
- Claude in Microsoft Foundry

AWS therefore has two routes, Google Cloud has two, and Microsoft has Foundry. One check applies to Claude Opus 5.6 on cloud platforms: confirm that you meet its data retention requirement, which is 30 days unless your organization is eligible for zero data retention with that model.